**We run Managed Agents through Claude Platform on AWS and want to use a self-hosted environment. Will those sessions be able to remember things between runs?**

Not through memory stores. On Claude Platform on AWS, Claude Managed Agents sessions that run on self-hosted environments can't attach a memory store.

Memory stores are the beta feature that lets an agent keep user preferences, project conventions, prior mistakes and domain context across sessions. By default, a session starts with a fresh context, and the state the agent built up is gone when it ends. The feature itself is available in beta on Claude Platform on AWS, with the `agent-memory-2026-07-22` header on memory store calls. The restriction concerns the self-hosted environment, so account for it when deciding where sessions that need a store will run.